**Q: Our container restarted overnight and the Claude Agent SDK agent lost everything. What was it keeping locally, and will this happen on scale-down too?**

It will. By default the Agent SDK keeps three kinds of state on the container's filesystem: session transcripts, `CLAUDE.md` memory files, and the artifacts in the session's working directory. All three are lost when the container restarts, when it is scaled down, or when it moves to a different node.

Keeping them takes deliberate setup. Transcripts can be persisted across hosts with a `SessionStore` adapter, while the memory files and other working-directory artifacts need separate storage, for example a mounted volume or an object-store sync.